**Q: My company uses the Claude API and we also pay for a Team plan. Where does Anthropic answer privacy questions for business accounts like ours?**

Go to the Anthropic Privacy Center at privacy.claude.com and open the collection called "Commercial Customers". Its stated scope is the API, the Console, and the Team and Enterprise plans, so both your API usage and your Team plan fall under it. The collection gathers articles on subjects such as model training, data retention, server locations, zero data retention agreements and the Data Processing Addendum (DPA). The direct address is https://privacy.claude.com/en/collections/10663361-commercial-customers.